**Grader passes in the morning, fails at night**

*One pass/fail check in our Claude agent's eval compares against the current time. Another looks at files we seed before the run. Harmless?*

Both deserve suspicion. `/claude-api hillclimb` spot-checks the graders your gates depend on before round 1, and a grader must meet two conditions. It reads the artifact that the agent actually writes. And nothing outside the fixture, the setup belonging to the test case, can flip its verdict. The wall clock and pre-seeded files are named examples of such outside influences, along with host repo state. Ask whether either check's verdict could change while the agent's output stays the same. If so, that grader has escaped its fixture and is measuring the environment, not the agent.